**Qodo: coding standards and code review inside Claude Code**

Qodo is a plugin in the Claude plugin marketplace that brings Qodo's codebase intelligence, coding standards, and code review into a coding agent. Its listing says that it "brings shift-left code review directly into your Claude Code workflow." The phrase *shift-left* refers to moving review toward the earlier stages of development, and the plugin's design reflects this: part of its work happens before any code exists.

The plugin connects to Qodo's AI-powered code quality platform for two purposes. The first is to retrieve relevant coding rules before code is written or refactored. The second is to resolve feedback on a pull request (PR) without leaving the agent session. According to the listing, the plugin enforces an organization's coding standards consistently across the entire development lifecycle.

Each purpose has its own skill. The qodo-get-rules skill handles the first. When code is about to be written, edited, or refactored, it queries Qodo's rules database and uses semantic search to find the rules most relevant to the current task. The applicable standards come back ranked by relevance.

The qodo-pr-resolver skill handles the second. It is run with `/qodo-pr-resolver`, and it fetches Qodo's AI-generated review comments on the pull request for the current branch. The developer can then fix the issues interactively, one by one, or in batch mode, all at once.